Which time limit applies to a Claude API call from the Anthropic PHP SDK depends on the kind of call. A non-streaming request made with `$client->messages->create()` gives up after 10 minutes by default, and the request option that changes this is `timeout`. A stream from `$client->messages->createStream()` that has begun fails by default once 5 minutes pass with no data, and a different option, `streamIdleTimeout`, adjusts that allowance. Values for both are written in seconds, so one minute of permitted silence on a stream is `60`.

```php
use Anthropic\RequestOptions;

$client = new Client(requestOptions: RequestOptions::with(streamIdleTimeout: 60));
```